**"Sign in with your Console account"**

"Sign in with your Console account" is a keyless sign-in option in Claude Code, found under `/login` → Anthropic Console. Version 2.1.243 added it as the recommended choice, alongside the option of creating an API key. It exists so that organizations that don't allow API keys can sign in.